The founder of a two-person scheduling app has begun scanning his code for security bugs with a model and has two questions: when is the first effort finished, and how often should it happen again?

Anthropic's May 27, 2026 guide "Using LLMs to secure source code" answers both for its find-and-fix loop, the repeating cycle of discovery, verification, triage and patching. On the first iteration with a codebase, the loop should run multiple times. The decision to stop rests on two things: the number of net-new findings, and the risk tolerance for that system. A count of zero is a poor stopping rule, since the guide says models are stochastic and a large codebase can keep yielding vulnerabilities even when the code is unchanged.

After the first iteration, the guide recommends continuing to scan either periodically or whenever the code meaningfully changes.